Which members an organization-owned Plugin is meant for is recorded in that Plugin's installation settings. To read those settings, to set or change one, or to take one away, an organization uses three beta endpoints of the Claude API. All three sit beneath one path and are together called the Plugin Installation Settings endpoints:

```
GET    /v1/organizations/plugins/{plugin_id}/installation_settings
POST   /v1/organizations/plugins/{plugin_id}/installation_settings/{target}
DELETE /v1/organizations/plugins/{plugin_id}/installation_settings/{target}
```